**What a teammate sees when attaching a tunneled server**

A teammate attaching a private MCP server to an agent picks out the tunnel in the agent MCP server picker by a label that its creator chose. The same label appears in the tunnel list and on the detail page. That label is the tunnel name. Nobody chooses the domain, which looks like `abcd1234.tunnel.anthropic.com` and is assigned automatically. MCP tunnels are in research preview on Claude Platform.